How far back does recording reach once an organization re-enables Anthropic's Compliance API? It reaches no further than the instant of re-enabling. With the API off from the 3rd of a month to the 10th, new activity events are recorded again starting on the 10th, and the week before stays empty. Two mechanisms resume in this forward-only way: the Activity Feed, which records organization-wide activity, and, in Claude Enterprise organizations, the capture of local session transcripts. Access Transparency events of enrolled organizations differ, since they are recorded throughout.